**Can I comma-separate the types when asking Managed Agents to preview both messages and thinking? And is it a session setting?**

Repeat the parameter instead. Live previews on a Claude Managed Agents stream are requested with the `event_deltas[]` query parameter, written once for each event type you want previewed:

```
GET /v1/sessions/{id}/events/stream?event_deltas[]=agent.message&event_deltas[]=agent.thinking
```

Only `agent.message` and `agent.thinking` are accepted, and you can send either or both. Any other value returns a 400, and so does a request carrying more than 100 values.

It is not a session setting. The opt-in belongs to the single stream connection that sent the parameter, so every connection that should receive previews, including one you reopen after a drop, has to include it in its own request.